**Requires review** puts the decision on a member's Claude plugin in the hands of an Owner, who approves or denies the submission to the organization's library. The submitter can't approve their own submission and learns the outcome by email. There is one exception to the wait: a person who can approve what members publish can have their own plugin skip that review. This **Publishing** setting applies to Team and Enterprise organizations.